Three keys turn up when a site-reliability engineer at a food-delivery app inventories the jobs that read organization settings from Claude's Compliance API. One key carries only `read:compliance_org_settings` and its job gets a 403 on every run. The other two hold `read:compliance_org_data`. The engineer's ticket says "edit permissions on all three".

The ticket needs rewriting. A Compliance Access Key's scopes are immutable after creation, and `read:compliance_org_settings` is retired, so the failing key has to be replaced, in this order:

1. Create a new Compliance Access Key with `read:compliance_org_data` selected.
2. Update the integration to use the new key.
3. Delete the old key.

The two keys that already carry `read:compliance_org_data` are unaffected by the retirement. They keep working against `GET /v1/compliance/organizations/{organization_id}/settings` and need no change.